`mcp_connection_failed_error` is an error type reported in `session.error` events in Claude Managed Agents (beta). It means that a Model Context Protocol (MCP) server could not be reached because of a network error, a timeout, or an HTTP failure unrelated to authentication. The same type also appears when the organization has turned off the MCP connector, the feature that links agents to MCP servers.